An administrator looking for a way to erase one session transcript will not find it among the Compliance API's local or remote session endpoints, since both families only read data. Deletion can still happen as a side effect of a different call. When a Claude Enterprise organization uses the Compliance API to delete a project from the new projects experience, the project's remote sessions are deleted along with it.